Customers of a wash-and-fold laundry send pickup requests like "two bags Thursday, no softener." The developer wants those as typed records, and the team has agreed to choose from the Haiku and Sonnet families only. Which model IDs belong on the shortlist?

The feature involved is structured outputs: a JSON schema goes out with the Claude API request, and Claude's response follows it. Six models from those two families support it.

Haiku contributes two, `claude-haiku-5-5` and `claude-haiku-4-5-20251001`. Sonnet contributes four: `claude-sonnet-5-6`, `claude-sonnet-5-5`, `claude-sonnet-5` and `claude-sonnet-4-6`.

In the Anthropic Python SDK, the chosen ID is the `model` argument of `client.messages.parse()`, alongside a Pydantic model such as a pickup-request class passed as `output_format`. The Haiku 4.5 ID includes its date suffix.